A developer adding shell access to a new Claude API integration wants a tool version that works on every current Claude model without a beta header. That version of the bash tool is `bash_20250124`. Its model support reaches back to the retired Claude Sonnet 3.7 and includes everything released since. A Python SDK request to `claude-opus-5-6` can declare it directly:

```python
client = anthropic.Anthropic()

response = client.messages.create(
    model="claude-opus-5-6",
    max_tokens=1024,
    tools=[{"type": "bash_20250124", "name": "bash"}],
    messages=[
        {"role": "user", "content": "List all Python files in the current directory."}
    ],
)
```